`~/.claude/feedback/drafts/` is the folder where unsent Claude-drafted feedback remains, stored as JSON files, after Claude Code removed that feature on December 7, 2026. The drafts aren't kept indefinitely. Claude Code's automatic cleanup can delete a draft once 30 days have passed since it was last saved, and deletion can come sooner if your `cleanupPeriodDays` setting is shorter than that.